**Long Claude Code conversations flicker a lot. Is there a fix, and does my `tui` setting matter?**

Try fullscreen rendering, a research preview in Claude Code that reduces flicker and keeps memory flat in long conversations. One way to enable it is setting the environment variable `CLAUDE_CODE_NO_FLICKER` to `1` before launch:

```bash
export CLAUDE_CODE_NO_FLICKER=1
claude
```

As for your `tui` setting, the variable overrides it. If you get fullscreen rendering even though `tui` says otherwise, look for `CLAUDE_CODE_NO_FLICKER` in your shell profile or in a settings `env` block. You can also skip the variable and switch from inside a session with the command `/tui fullscreen`.